**`disallowedTools`, `permissionMode` and the skills field for Claude Code agents**

`disallowedTools` is a field in Claude Code custom agent definitions that explicitly blocks tools; it was added in version 2.0.30 on October 30, 2025. `permissionMode` is another custom agent field, introduced in version 2.0.43 on November 18, 2025. That later version also added a skills frontmatter field, which declares the skills to auto-load for subagents.